**Q: Format for few-shot examples in a chain-of-thought text-to-SQL prompt for Claude?**

Give each worked example three parts: the question, numbered reasoning steps, and the matching SQL. The Claude Cookbook guide "Text to SQL with Claude" (September 23, 2024) wraps each one in `<example>` tags holding a `<query>`, a `<thought_process>` and an `<sql>` block. The steps cover things such as which tables to join, which keys to match, what to filter and what to return:

```
<example>
<query>List all employees in the HR department.</query>
<thought_process>
1. We need to join the employees and departments tables.
2. We'll match employees.department_id with departments.id.
3. We'll filter for the HR department.
4. We only need to return the employee names.
</thought_process>
<sql>SELECT e.name FROM employees e JOIN departments d ON e.department_id = d.id WHERE d.name = 'HR';</sql>
</example>
```

All the examples go together inside an outer `<examples>` block in the prompt.